**Timeline: what Anthropic launched for Claude on May 1, 2024, and what it said would follow**

**May 1, 2024: launched**

Anthropic announced a new Team plan for Claude and a Claude iOS app on the same day.

- The Team plan gave teams a workspace, with increased usage for members and tools to manage users and billing. Anthropic called it the best way for teams across industries to use the Claude 3 model family.
- That family came in full. Opus, Sonnet and Haiku were all offered, so a team could pick whichever model best suited its business needs.
- The iOS app arrived with vision capabilities. Users could draw on photos in their library, take new ones, or upload files, and Anthropic said this supported real-time image analysis, contextual understanding and mobile-centric use cases on the go.

**"In the coming weeks": planned**

The same announcement said that additional collaboration features would be released later. Anthropic named three:

1. Citations from reliable sources, for verifying AI-generated claims.
2. Integrations with data repositories such as codebases or CRMs (customer relationship management systems).
3. Iterating with colleagues on AI-generated documents or projects.

Anthropic added that it would release these "while maintaining the highest standards of security and safety." On May 1, 2024, the three collaboration features were stated plans with no specific release date given, whereas the workspace, the Claude 3 models and the app's photo and file support were part of the launch itself.